The lead-finder skill in Anthropic's Small Business plugin directs Claude to pull contacts by job title rather than by name. For SMB targets, it names five decision-maker titles worth searching: owner, president, general manager, operations manager, and facilities manager. The skill's sourcing guide adds a caution that titles vary enormously by trade, so Claude is to check what the business owner's existing contacts are called and search for those titles.